**Q: I spend my whole day in a terminal and assumed MCP Inspector V2 would be browser-only, since people call it web-based. Am I out of luck?**

That assumption is too narrow. The Model Context Protocol (MCP) Inspector V2 Working Group has three front-ends in scope, all in the `modelcontextprotocol/inspector` repository:

- The Web Inspector UI is browser-based and built on Mantine and TypeScript.
- The CLI Inspector is a command-line interface.
- The TUI Inspector is a terminal UI.

The CLI and TUI Inspectors share Inspector Core, the shared-code architecture that supplies common MCP and protocol interfaces to the front-ends. When the group's charter was adopted on 2026-04-11, it listed the CLI and TUI Inspectors as In Progress.